**Q: I've used a few Claude Code skills. How does eval-audit-and-sweep decide from my wording whether to review my eval or compare models?**

The eval-audit-and-sweep skill in Anthropic's cwc-workshops repository gives Claude example phrases for each of its two phases. Requests like "is my eval any good" or "review my eval" go to Phase 1, the audit, which checks the eval for common reliability issues. Requests like "which model should I use" or "what's the cheapest config that still passes" go to Phase 2, the sweep, which runs the eval across models and parameters and produces a recommendation. When a request covers both or is ambiguous, Claude is told to start with Phase 1.